During code review, Yuki flagged what looked like an oversight in a colleague's airline help bot. The Claude API request had long instructions in the system prompt and a baggage handbook attached as a document in the user message, but only the handbook was marked for reuse. She suggested marking the instructions too.

The single marker already covers them. With prompt caching in the Claude API, the `cache_control` marker shows where caching stops, and the API caches everything from the start of the request through the marked block. A request's parts always come in the same order: tools, then the system prompt, then the messages. The handbook sits in the messages, so the system prompt comes before it and is cached along with it. The system prompt needs no `cache_control` marker of its own, and the traveler's question goes after the marked handbook.